**Dropbox connector for Claude**

The Dropbox connector for Claude is an entry in the Claude marketplace on claude.com, where it carries the tagline "Search, organize, and take action on your Dropbox content." It connects a user's Dropbox files directly to Claude. According to its listing, that connection lets the user do four things without switching tools: search their files, organize them, save generated content, and create sharing links. The marketplace page offers an "Add to Claude" button for the connector.